**Putting a time limit on a scheduled task's approvals**

Lasting approvals let a scheduled task in Claude Desktop on third-party (3P) finish its runs unattended, and an organization can limit their lifetime to a number of days. The limit applies to approvals of connector tools and of file deletion. Some approvals fall outside it; for instance, a lasting approval for a built-in tool, covering a shell command, a file path, or a website, has no time limit. The number of days is set with `mcpScheduledTaskApprovalLifetimeDays`.